Getting a Windows application from startup to a confirmed Zoom Video SDK session takes four steps, and their order matters. The last step is a callback, `onSessionJoin`, so two things come ahead of it: a `joinSession` call carrying the JWT and, earlier still, an `addListener` call that registers the delegate object on which the callback arrives. SDK initialization (InitSDK) precedes all of them. This sequence of initialize, add listener, join and callback is the "Session Join Pattern" in the partner-built Zoom plugin for Claude.